Diego is building an admin dashboard that shows every revision of a skill. His first attempt treats the Claude API's reply as a plain list and loops over it directly, and the table on screen stays empty.

The reply from List Skill Versions (`GET /v1/skills/{skill_id}/versions`) is an object with two fields, not a bare array. The field `data` holds an array of `SkillVersion` objects, one per version. The field `next_page` holds either a string token for fetching the following page or `null` when nothing remains. An example response looks like this:

```json
{
  "data": [
    {
      "id": "id",
      "created_at": "2024-10-30T23:58:27.427722Z",
      "description": "description",
      "name": "name",
      "skill_id": "skill_01JAbcdefghijklmnopqrstuvw",
      "type": "skill_version"
    }
  ],
  "next_page": "next_page"
}
```

Diego changes his loop to read from `data` and shows a "load more" button whenever `next_page` is a string.